The deal-team-summary skill in Anthropic's corporate-legal plugin (anthropics/claude-for-legal) names three things it does not do. It does not make the materiality call, and instead reports the calls made when the findings were extracted. It does not decide what the deal team does about a finding, and only surfaces the decision. It also does not distribute the brief: the skill drafts it and a human sends it.